`kling-2.6-pro`, `kling-2.1-pro` and `kling-2.1-standard` are older Kling video models that the QuickDesign skill says are retained for users with prior workflows. For new work the skill says to default to the `kling-3-*` models, such as `kling-3-pro`. The Kling models can be compared in the QuickDesign CLI (@quickdesign/cli) by filtering the video cost list:

```bash
quickdesign cost --category video | grep kling
```